The finance lead at a small logistics firm is drafting next quarter's software budget. One engineer wants to try an AI coding assistant through the company's developer account rather than through a monthly subscription, and the finance lead needs to know how that usage would be charged. For Claude Code, the answer depends on the sign-in. When Claude Code is used with a Claude Console account, it consumes API tokens at standard API pricing. Tokens are the units in which API usage is counted, so the engineer's cost follows the tokens consumed. The other routes into Claude Code are the Claude Pro, Max, Ultra, Team, and Enterprise plans, where the user signs in with Claude credentials instead of Console credentials.